**`subagents.predefined_agents` and `workflows.predefined_agents`**

`subagents.predefined_agents` and `workflows.predefined_agents` are two independent lists in the `multiagent` block of a Claude Managed Agents (beta) agent definition. The first names the agents that the agent can delegate to. The second names the agents that a dynamic workflow, a background program running many agents, can use. Both start empty, and putting an agent in one does not add it to the other. They exist under the `multiagent_20261001` type, which is not available on Amazon Bedrock.